The ingress/egress graph spec in the claude-tag-oncall plugin's charts reference fixes only the picture of traffic flowing in and out at a boundary. The queries behind it come from the responder's own tools. The reference names three examples of such data: the cloud provider's quota and flow metrics, the proxy's byte counters and the load balancer's logs.